**What happens to a tool if I simply omit `defer_loading` while tool search is on? And is that ever a good idea?**

A tool without `defer_loading` loads into Claude's context immediately, and Claude can call it with no search first. On the Claude API that is the recommended treatment for your 3–5 most frequently used tools.

As an example, suppose an assistant calls `search_files` in most conversations and `get_weather` rarely. Leave the field off `search_files` so it is available from the start, and set `defer_loading: true` on `get_weather` so it loads only when Claude discovers it through search. The tool search entry itself, such as `tool_search_tool_bm25_20251119`, also stays non-deferred. Tool search works on Claude 4.5 and later models.